**Standard retention for `skills` and `mcp_servers` data**

Anthropic's standard retention policy governs the data handled when a Claude Messages API request includes `skills` or `mcp_servers`, as it does skill data at `/v1/skills`. Zero data retention (Legacy, or Enterprise Frontier Safeguards in beta) doesn't extend to those features, and neither does HIPAA readiness. They are Agent Skills and the MCP connector. The research preview at `/v1/tunnels`, MCP tunnels, is likewise marked "No" for both arrangements.